**Our managed settings file for Claude Code sets a policy helper. If I put the Code Mode block in the file's `env`, am I finished?**

Not yet; one more edit is needed. Code Mode is Claude Code's experimental feature in which Claude writes JavaScript to make tool calls, and you block it for an organization by setting `CLAUDE_CODE_EXPERIMENTAL_CODE_MODE` to `0`. When your MDM policy or managed settings file sets a policy helper, the variable also belongs in the helper's output. Go through each `managedSettings` object that the helper already outputs and add the entry to that object's `env` block:

```json
"env": {
  "CLAUDE_CODE_EXPERIMENTAL_CODE_MODE": "0"
}
```

Keep the variable in the policy or file itself too, since the helper edit is an addition and not a replacement.